**Q: A fallback kicked in halfway through a multi-turn conversation. What do I put in the next request, and does it matter that I don't stream?**

For server-side fallback on the Claude API, where the `fallbacks` request field lets another model take over a refused request, both questions have defined answers. Anthropic's "Server-side fallback responses" reference specifies what a response holds after a fallback, and it does so both with streaming and without it. Since you don't stream, the non-streaming description is the one to parse against.

The same reference states what to send back on the next turn. Build your follow-up request from that rule so that the conversation continues correctly after the fallback.